A game studio connects Claude Enterprise to its bug tracker through an MCP tunnel. After a token appears in a screen recording shared with contractors, an Owner opens the tunnel's page under **Organization settings > Tunnels** in claude.ai. She looks for a **Connect tokens** section so she can revoke the token, and the page has none.

That absence tells her which response to follow. Before acting on a leaked MCP tunnel credential in Claude Enterprise, the first check is whether the tunnel is a research preview tunnel. Any one of three signs on the tunnel's page sends you there: a **Beta** badge, a **Beta token**, or no **Connect tokens** section. In that case, start with the response for a research preview tunnel. This check comes first, ahead of the question of whether more than one kind of credential was exposed.